**To save typing, should I just make `cma-server` my default `ant` profile? I've exported `ANTHROPIC_BASE_URL` for our self-hosted Claude Managed Agents server, and I use Claude Code on other projects.**

Don't, given that you use Claude Code. Make sure a different profile is the default, because otherwise Claude Code can send your token to the Claude API.

Name the profile per command instead. Once `ANTHROPIC_BASE_URL` points at your server, `ant beta:worker` commands reach it; they ignore `--profile`, so the variable is what directs them. For other `ant` commands, pass `--profile cma-server` to use the profile that `cma-server-admin login` wrote.

Also run Claude Code in a separate terminal from the one where you exported the variable, since Claude Code reads `ANTHROPIC_BASE_URL` as well.